The trip-planning app worked until a three-week itinerary finally finished. Then the Python loop that had been continuing Claude Opus 5.6's long answer crashed while reading a field that was missing.

The app uses Resumable Messages, a beta feature enabled with the `resumption-2026-10-08` header, which spreads one assistant turn over several requests. A paused response carries a resumption token in `stop_details.resumption`. At a stop such as `end_turn` or `tool_use`, `stop_details` has no `resumption` field at all, so the code has to allow for its absence. Resume only while a token of type `available` is present. Once it is gone, stop sending resuming requests and read `stop_reason` to choose the next step.

```python
resumption = None
if details := response.stop_details:
    match details.type:
        case "max_tokens" | "server_timeout" | "pause_turn":
            resumption = details.resumption

if not (resumption and resumption.type == "available"):
    print(response.stop_reason)  # decide what to do next
```